To have the status line command run again on a timer, every N seconds, Claude Code 2.1.97 of April 8, 2026 introduced a status line setting named `refreshInterval`. A status line command that needs to know whether the current directory sits inside a linked git worktree could, from the same version, read a field of its JSON input that is set in that case: `workspace.git_worktree`. The field appeared once more in the release notes for 2.1.98.